A manufacturer's chief information security officer has a long list of separate weaknesses. What he lacks is a picture of how an attacker using AI might link them together, and a plan for what to strengthen.

Palo Alto Networks offers an expert-led service for this, Unit 42 Frontier AI Defense. According to Anthropic's May 21, 2026 article on its cybersecurity partners, the service uses Claude Opus to find hidden vulnerabilities, map how they chain into critical attack paths, and build a roadmap for hardening against AI-enabled attacks. It pairs that exposure analysis with a benchmarked blueprint for machine-speed defense and with hands-on transformation work.

Sam Rubin, SVP of Unit 42 at Palo Alto Networks, gave the rationale: "As attackers weaponize frontier models to automate cyberattacks, the defense must move faster."